**Why a session can outlive `--kill-session-after-min` on a Claude Code runner**

Reaching the `--kill-session-after-min` limit doesn't cut off a turn on the spot. A Claude Code self-hosted runner, part of the public beta for Team and Enterprise plans, allows 15 minutes by default for the running turn to end or the release to complete before terminating the session. That grace period has no CLI flag and is set in milliseconds through `SELF_HOSTED_RUNNER_MAX_LIFETIME_GRACE_MS`, whose default is `900000`. To shorten it to five minutes:

```bash
export SELF_HOSTED_RUNNER_MAX_LIFETIME_GRACE_MS=300000
```